`kubectl get secret` begins the command that prints the certificate authority (CA) fingerprint of a Helm install of an MCP tunnel in Claude Enterprise. It extracts `ca.crt` from the secret, decodes it from base64, and hands it to `openssl` for a SHA-256 fingerprint:

```bash
kubectl -n mcp-tunnel get secret mcp-tunnel -o jsonpath='{.data.ca\.crt}' | base64 -d |
  openssl x509 -noout -fingerprint -sha256 | cut -d= -f2 | tr -d : | tr A-F a-f
```

This applies on release 3.0.0 or later, and not to installs that use your own server certificate. With another install name, put that name wherever `mcp-tunnel` appears.